Screenshot-and-click control lets an agent act in a browser by viewing a screenshot and clicking. An agent that also needs to refer to page elements, enter input into forms, manage tabs, get reports on downloads, or upload files can use an Anthropic client toolset that adds those five capabilities on top of that control. The upload capability is opt-in. The toolset is `browser_toolset_20260801`, known as the browser use tool.